To keep a spoken exchange running smoothly, Anthropic has Claude's voice mode run the fastest version of the model that the user has chosen. That choice is not locked in when the conversation begins. Someone with access to more than one of Claude Haiku, Claude Sonnet and Claude Opus can move from one to another partway through talking by using the model picker, as Anthropic described on July 23, 2026.